At a bakery-inventory startup, the usual ladder for a failed save runs: refresh the browser, then ask someone more senior, then delete and start over. A developer reaches for it after reading "This control's attestation has a comment that this page no longer shows for your organization."

For this message on the Security posture page in claude.ai, the first step is to contact the Anthropic account team; the message itself asks for that before any clearing. A reload does not end the refusal. Passing the save upward does not solve it either, as the refusal can apply to every member who can attest, an Owner included. Retrying also carries a risk, because in some cases the save goes through and can delete the comment unseen. Deleting is the costliest rung: clearing irreversibly removes the hidden comment and ends an attestation still in effect.